Tomás keeps starting his Java weather program by hand in a terminal, then asks Claude for Desktop about storm alerts and gets no use of his tools. The app needs to be told that the server exists and how to launch it. For the Spring AI Java weather server, a Model Context Protocol (MCP) server on protocol version 2025-11-25, the macOS/Linux entry in `claude_desktop_config.json` is:

```json
{
  "mcpServers": {
    "spring-ai-mcp-weather": {
      "command": "java",
      "args": [
        "-Dspring.ai.mcp.server.stdio=true",
        "-jar",
        "/ABSOLUTE/PATH/TO/PARENT/FOLDER/mcp-weather-stdio-server-0.0.1-SNAPSHOT.jar"
      ]
    }
  }
}
```

The key `spring-ai-mcp-weather` is the server's name. The `command` and `args` values together make Claude for Desktop run `java -Dspring.ai.mcp.server.stdio=true -jar` on that JAR. Tomás substitutes his real absolute path, saves, and restarts Claude for Desktop.